Tomás edits an internal newsletter for a software consultancy, and he needs a two-line summary of an executive interview so that colleagues can decide whether to read the whole transcript. The piece is Anthropic's Office Hours Q&A with DoorDash.

Anthropic's own introduction gives him the outline. It said that Boris Cherny, creator of Claude Code, sat down with DoorDash co-founder and CTO Andy Fang to talk about three things: giving everyone tokens to experiment, landing projects in 3 to 5x less time, and why leaders have to play with the tools themselves.

For the newsletter, Tomás can list those three themes in that order. The phrase "3 to 5x less time" is the wording of Anthropic's introduction to the DoorDash conversation, so he should quote it exactly and credit it there instead of presenting it as a general result.